The helper `files_from_dir` in `anthropic.lib` (Anthropic Python SDK) takes a local skill directory and provides it as `files` to `client.skills.create`, producing a custom skill for Claude Managed Agents (beta). On the returned object, `id` is the new skill's ID and `latest_version_id` identifies its latest version.

```python
import anthropic
from anthropic.lib import files_from_dir

client = anthropic.Anthropic()

skill = client.skills.create(
    files=files_from_dir("example_skill"),
)

print(f"Created skill: {skill.id}")
print(f"Latest version: {skill.latest_version_id}")
```